Warehouse staff at a furniture distributor open a file picker in their AI application and see `inv_q3_recon`. Nobody outside accounting knows what it means. Tobias, who maintains the server behind the picker, considers renaming it, but his scripts depend on that string.

He can keep it. In the Model Context Protocol (MCP) 2026-07-28 schema, a `Resource` (a known item the server can read) has two labels. `name` is intended for programmatic or logical use. The optional `title` is for UI and end-user contexts, written so that even people unfamiliar with domain-specific terminology understand it.

```json
{
  "uri": "file:///finance/inv_q3_recon.csv",
  "name": "inv_q3_recon",
  "title": "Third-Quarter Stock Check"
}
```

The staff saw the cryptic string because, when `title` is not provided, `name` should be used for display. Adding `title` supplies the readable label and leaves `name` untouched.